An administrator asked to export Claude Code sessions, commits and estimated costs needs an organization against which Admin API calls can run, since the Claude Code Analytics API is part of the Admin API. A claude.ai Team plan organization doesn't qualify, and an individual Console account can't create the Admin API key. If the company has an organization in the Claude Console, the Admin API can be used with it, so the place to work from is that Claude Console organization.